To shrink the APK of an Android app built with the Zoom SDK, a developer can list just the CPU architectures it must run on. In the app module's `build.gradle`, this example supports a broader range of devices:

```gradle
android {
    defaultConfig {
        ndk {
            abiFilters 'arm64-v8a', 'armeabi-v7a'
        }
    }
}
```

Writing `abiFilters 'arm64-v8a'` instead limits the build to modern devices. This technique is called ABI filtering, and it is Zoom's primary recommendation for cutting APK size, as described in the SDK Size Optimization guide of the Zoom plugin for Claude.